`CLAUDE_CODE_DISABLE_AUTO_MEMORY` accepts two values in Claude Code. At `1`, the environment variable disables auto memory, and Claude then neither creates auto memory files nor loads them. At `0`, it forces auto memory on, even in cases where `autoMemoryEnabled: false` would have disabled the feature. This shell example turns auto memory off for the terminal session:

```bash
export CLAUDE_CODE_DISABLE_AUTO_MEMORY=1
claude
```